Marguerite, a bookkeeper, wants every result from Claude Cowork to put totals in a table and dates in day-month-year order, whatever the task. She has been typing that request again and again and cannot find where to save it permanently.

The place is Instructions for Claude, the standing rules that apply to every task a user runs. To edit them, she opens Settings and searches for "instructions". One check matters at this point: if the results also list a separate field named Global instructions, that is the field to use for Cowork tasks. If no such field is listed, she writes her formatting rules in Instructions for Claude. Once the table and date rules are saved in the right field, they act as background rules for each task she runs.